A Claude Enterprise organization may want only some of its members to file tickets with Anthropic's human support team, while the rest rely on AI support that resolves many common questions on the spot. That choice is made with the Support contacts setting. The people designated there can open tickets with humans, and anyone left out of the designation receives AI support.